**After setting `inference_geo: "us"` on Claude Opus 4.6, our Priority Tier capacity drains faster. Is that a metering bug?**

It's expected. On the Claude API, `inference_geo: "us"` requests US-only inference, and on Claude 4.6 and later models each token of such a request draws down 1.1 tokens of Priority Tier capacity. The rate applies to input tokens and to output tokens.

Pricing is the reason: US-only inference costs 1.1x on Claude 4.6 and later models, and capacity drawdown mirrors relative price. A request producing 1,000 output tokens consumes 1,100 tokens of output capacity, where an ordinary request would consume 1,000.

This concerns only organizations with an existing Priority Tier commitment, because service tiers are legacy and new commitments aren't sold.